A developer has inherited an Android app written in Kotlin from a colleague who left, and she works in Claude Code most of the day. She wants to know whether Anthropic has a plugin that gives Claude Code language-level tooling for that codebase.

The plugin she is looking for is kotlin-lsp. It lives in Anthropic's claude-plugins-official repository on GitHub, in the `/plugins` folder, which holds the internal plugins that Anthropic develops and maintains. The kotlin-lsp plugin is a Kotlin language server plugin for Claude Code, and it provides three things: code intelligence, refactoring, and analysis.

To use it, she enables the plugin and installs the Kotlin LSP CLI so that `kotlin-lsp` is on her `PATH`. The repository also warns users to make sure they trust a plugin before installing, updating, or using it.